The timing log of a bicycle repair helper built on the Claude API looks excellent, yet riders report staring at an empty box. The app has thinking turned on, and the developer's timer stops as soon as Claude starts thinking, well before any repair advice reaches the screen.

That timer ends too early. Time to first output (TTFT), as `/claude-api latency-optimize` defines it, is how long it takes for the first text or tool call to appear after any thinking. The clock keeps running while Claude thinks. For that reason TTFT is the same measure as time to first visible output.

To correct the log, the developer lets the timer run through the thinking and stops it at the first text or tool call that follows. The new figure includes the stretch that riders spend looking at the empty box.